Messages from a warehouse's inventory bot all look alike in Zoom Team Chat, and the shift supervisor would like related lines held together with a stripe of color down the side so they stand out.

The layout component for this is `section`. As the message card reference in the partner-built Zoom plugin explains (the plugin lives in Anthropic's knowledge-work-plugins repository), it groups other components and can show an optional colored sidebar. The grouped components go in a nested array named `sections`, with the plural spelling, while the component's own `type` is the singular `section`. The stripe's color is a hex value given in `sidebar_color`. Since the sidebar is optional, the component can also serve for grouping alone.

```javascript
{
  "type": "section",
  "sidebar_color": "#3b82f6",
  "sections": [
    { "type": "message", "text": "Grouped content" }
  ]
}
```